The startup line `Connected over protocol {protocol_version} with tools: {tool_names:?}` shows which Model Context Protocol (MCP) version the Rust tutorial client and its server settled on, next to the names of the server's tools. If the word `unknown` appears in the version position, the session had no peer information to report. The value comes from the rmcp session method `peer_info`, converted to a string like this:

```rust
session
    .peer_info()
    .map(|info| info.protocol_version.to_string())
    .unwrap_or_else(|| "unknown".to_string())
```